`result: "allow"` on a processed `user.tool_confirmation` event does more than approve a call in the Claude Managed Agents reference custom tool loop (TypeScript, beta sessions API). It also ends any approval prompt that the client still has open for that call, whoever sent the event.

```typescript
const approved = await approvedByUser(call.name, call.input, signal);
```

`approvedByUser` is the prompt function you write. It receives an `AbortSignal` and should stop when the signal aborts. The loop uses only the first processed confirmation for a call as its decision.